Customer-managed encryption keys change how a Claude Enterprise organization gets its audit logs. When an organization on an Enterprise plan uses these keys, it can't export data with the "Export logs" button, the control that Owners and Primary Owners otherwise use for audit log exports. The audit log events remain reachable, because they are available in the Compliance API.